**Cases where Auto mode still asks about built-in tools**

Auto mode in Claude Desktop on third-party (3P) deployments normally lets a safety classifier decide on write tools of bundled MCP servers. When `toolPolicy` has no entry covering the tool, Claude still asks the user in three cases:

- The call is to a GitHub tool in a Code session, including a scheduled task's run in the Code tab.
- The user set the tool to **Always ask**, in Claude Desktop 20.12914.0 or later.
- The tool is one of the eleven Microsoft 365 tools that ask in Auto mode.